**Q: How much data does Aura Intelligence run through Claude, and what do clients learn from it?**

With Claude in Amazon Bedrock, Aura Intelligence processes and analyzes over 200 million titles and industry pairings, according to Anthropic's case study on the company. That data comes in multiple languages. Titles are paired with industries because the same job title can mean different things in different sectors. Aura, which runs a workforce analytics platform, helps its clients analyze four kinds of insight: hiring trends, skills evolution, workforce dynamics and competitor benchmarks.